"Interview and Research" is a step in the `skill-creator` skill from anthropics/claude-plugins-official. In it, Claude proactively asks the user about edge cases, input/output formats, example files, success criteria and dependencies, and waits to write test prompts until these are ironed out. Claude also checks which MCPs are available. If they are useful for research, such as searching docs, finding similar skills or looking up best practices, it researches in parallel via subagents when those are available and inline otherwise. The aim is to come prepared with context and reduce the burden on the user.